A Claude for Government tenant allowlist can appear to work while remaining open to bypass. The problem shows only when a client sends a tenant list of its own and the proxy fails to remove it: both values get through, and the outcome is either a bypassed restriction or failed requests for that client, according to how the appliance combines them. The cause is a proxy rule that appends rather than replaces. The fix for tenant restrictions is to write `Anthropic-Allowed-Tenant-Ids` with the gateway's "set" or "overwrite" action, which most secure web gateways provide, instead of "append" or "add".